**I'm new to Claude Managed Agents and I'd like my agent's tools to run in a sandbox I manage myself. Where do I even go to set one up?**

Open the Claude Console and go to the Environments page, which is where you create a self-hosted sandbox for Claude Managed Agents. The feature was announced in public beta for API accounts on May 19, 2026. A self-hosted sandbox lets the agent run its tools, along with the files those tools use, in an environment you configure instead of on Anthropic's infrastructure. The sandbox itself can live on your own infrastructure or with a managed provider such as Cloudflare, Daytona, Modal, or Vercel.